# How message reads are limited on Claude Platform

The Safety Cases API, a beta part of the Compliance API, lets an organization's own tools read the flagged messages in a Safety Case that Anthropic has sent. On Claude Platform, what a read can reach depends on the credential behind it.

The usual credential is an access token carrying the `flagged_messages:read` scope. Such a token is not a general key to the organization's traffic. A message is readable with it only when one of the organization's Safety Cases lists that message.

Messages sent with a user profile are a further exception. An access token cannot read them at all, and the attempt comes back as a 404 error. Anthropic instead writes the message's Transcript file to the workspace's Case bucket, provided the workspace has one, so the content can be reviewed there.

A second kind of credential can go further. In some organizations, some Enterprise Admin API keys are able to read a flagged message that was sent with a user profile. With such a key, the `anthropic-user-profile-id` header has to match the message being read:

- When the message has a user profile, the header must carry that profile's ID. Omitting the ID, or giving the ID of a different user profile, produces a 404.
- When the message has no user profile, the header must be absent. Supplying an ID on such a read also produces a 404.

A tool that holds one of these keys therefore decides on the header message by message, and does not set it once for all reads.